**`client.Beta.Organization.APIKeys` in the Anthropic Go SDK**

`client.Beta.Organization.APIKeys` is the beta service in the Anthropic Go SDK (anthropic-sdk-go) for working with an organization's API keys. It lists three methods. `Get` fetches one key by its ID, `Update` changes one key identified by its ID, and `List` returns a page of keys. All three use paths under /v1/organizations/api_keys.

```go
client.Beta.Organization.APIKeys.Get(ctx context.Context, apiKeyID string) (*anthropic.BetaAPIKey, error)
client.Beta.Organization.APIKeys.Update(ctx context.Context, apiKeyID string, body anthropic.BetaOrganizationAPIKeyUpdateParams) (*anthropic.BetaAPIKey, error)
client.Beta.Organization.APIKeys.List(ctx context.Context, query anthropic.BetaOrganizationAPIKeyListParams) (*pagination.Page[anthropic.BetaAPIKey], error)
```